**External Researcher Access Program: applying as a group**

Anthropic's External Researcher Access Program, which provides free API credits for high-priority AI safety and alignment research, recommends that a research program with multiple researchers and collaborators set up a single account representing the entire program. The group then submits an application at https://forms.gle/pZYC8f6qYqSKvRWn9. If Anthropic approves it, the credits are allocated to a single Claude Console organization ID, and the group can flexibly distribute them among its researchers.